**Q: New to this. If an MCP tool returns more than Claude Code's token limit, is the extra data just lost?**

Not for a successful result with no image content. When such a result exceeds the token limit (25,000 tokens by default, adjustable with `MAX_MCP_OUTPUT_TOKENS`), Claude Code saves it to a file. In the conversation, the result is replaced by a message that names the file's path, and Claude reads the file when it needs the content. This keeps a very large output from overwhelming the conversation context.

To look at the saved result yourself, check the session's `tool-results` directory under `~/.claude/projects/`.